An oral historian's research assistant is building a Windows tool for group interviews held on Zoom. He is unsure whether he will receive one blended soundtrack or each speaker separately. In the Zoom Meeting SDK for Windows, the `IZoomSDKAudioRawDataDelegate` interface offers both. `onMixedAudioRawDataReceived(AudioRawData* data)` delivers PCM audio mixed from all participants, and `onOneWayAudioRawDataReceived(AudioRawData* data, uint32_t node_id)` delivers audio from one specific participant. The example in the partner-built Zoom plugin's Windows Meeting SDK skill saves the blended track by appending each buffer to a binary file named `audio.pcm`, taking the bytes from `data->GetBuffer()` and the length from `data->GetBufferLen()`:

```cpp
void onMixedAudioRawDataReceived(AudioRawData* data) override {
    std::ofstream pcmFile("audio.pcm", std::ios::binary | std::ios::app);
    pcmFile.write((char*)data->GetBuffer(), data->GetBufferLen());
    pcmFile.close();
}
```

For per-speaker processing, his code belongs in the one-way callback, which the example leaves empty apart from a comment.